Mei-Ling is moving a prompt-measuring script from Microsoft Foundry to Google Cloud (Google managed). She changed the URL and the credentials, and now she is looking at a leftover line, `-H 'anthropic-version: 2026-10-21'`, unsure whether it carries over.

Her script uses Claude's Token Count API (beta reference), which counts the tokens in a Message without creating it. The documented requests for Amazon Bedrock, Claude Platform on AWS, Google Cloud (Anthropic managed) and Microsoft Foundry all send the API version as that `anthropic-version: 2026-10-21` header. The Google Cloud (Google managed) request puts the version in the JSON body, under a name spelled with an underscore:

```json
{
  "anthropic_version": "2026-10-21",
  "model": "claude-opus-5-5",
  "messages": [{"content": "Hello, world", "role": "user"}]
}
```

Mei-Ling removes the header and adds `anthropic_version` to the body.